**Just curious: when I chat with Sonnet 5.6 on claude.ai, what instructions has it been given behind the scenes? Is that secret?**

It is public. Anthropic publishes the system prompt, meaning the standing instructions supplied to the model for a conversation, that Claude Sonnet 5.6 uses on claude.ai and in the Claude apps. You will find it among the system prompts release notes, on a page specific to this model: https://platform.claude.com/docs/en/release-notes/system-prompts/claude-sonnet-5-6

Note the scope when you read it. The published text is the prompt for claude.ai and the Claude apps, and it is tied to the Claude Sonnet 5.6 version of the model.